**Q: My MCP client reports "decline" whenever someone presses Escape on an elicitation dialog. That counts as saying no, right?**

It doesn't. In Model Context Protocol (MCP) elicitation, where a server requests user input through the client, the 2026-07-28 specification assigns that case to `action: "cancel"`. Cancel means the user dismissed the request without making an explicit choice. Pressing Escape belongs here, as do closing the dialog, clicking outside it, and the browser failing to load. The `content` field is typically left out:

```json
{"action": "cancel"}
```

Send `"decline"` only when the user explicitly refuses, such as by clicking "Reject" or "No". The difference affects the server, which might prompt again later after a cancel but offer alternatives after a decline. Both actions exist in form mode and URL mode.